**Q: My understanding is that when the Employment Legal plugin for Claude looks at an offer letter, it takes the jurisdiction into account too. Correct?**

That is correct. The hiring-review skill in the Employment Legal plugin reviews an offer letter together with any restrictive covenants, and a jurisdiction check is included in the review. The substantive rules that it covers include covenant enforceability, pay transparency, salary-history limits and exemption criteria. This skill matches the plugin's broader description in the Claude marketplace, which says that Employment Legal reviews hires and terminations for jurisdiction-specific risk flags.